A Kotlin specialist contributing to Anthropic's Java client library has her editor set to her own company's style. Before she submits a patch that touches both Kotlin and Java files, she wants the code to match the project's conventions.

The anthropics/anthropic-sdk-java repository uses three tools. ktfmt handles Kotlin formatting, palantir-java-format handles Java formatting, and detekt performs static analysis, which examines code without running it. CONTRIBUTING.md gives a script for each task. To lint, meaning to check the code for problems:

```sh
$ ./scripts/lint
```

To format the code:

```sh
$ ./scripts/format
```

She runs `./scripts/format` to put her files into the repository's style and `./scripts/lint` to see whether anything in the patch is flagged.